`message.content()` returns the content blocks of a Claude response in the Anthropic Java SDK, where `message` is the `Message` returned by a Messages API call. A content block is one piece of the reply. Each block offers `text()`, and chaining `ifPresent` onto it runs the given lambda only when the block is a text block. Inside the lambda, `textBlock.text()` is the text to print.

```java
Message message = client.messages().create(params);
for (var block : message.content()) {
    block.text().ifPresent(textBlock -> IO.println(textBlock.text()));
}
```